`../gateway.yaml` is the gateway configuration file that the Claude Gateway Terraform (Cloud Run) example in anthropics/claude-code reads, and it must be created and filled in before applying. The user copies it from the template:

```bash
cp ../gateway.yaml.example ../gateway.yaml
```

Every `REPLACE_ME` placeholder in the copy must then be replaced, since Terraform enforces through a precondition that none remains. Git ignores `gateway.yaml`; the file committed to the repository is the template, `gateway.yaml.example`.